At two in the morning, an analyst in a retailer's security operations team sees a burst of file reads under an employee's name. She cannot tell whether the employee did it or the employee's agent did, and the agent vendor's records sit on a separate website she has to log in to.

Jason Clinton, Anthropic's Deputy CISO, addresses this gap in his CISO guide to agentic AI with a requirement that any agent environment should be able to meet: telemetry goes to your SIEM over OpenTelemetry. The SIEM is the system where the security team already investigates things, and agent actions have to be distinguishable from user actions there. The vendor should deliver that data as "a stream you can point somewhere, not a dashboard you have to visit."